**We post a lot of photos and charts on Mastodon, and I want the descriptions done properly. What does the Automations.app plugin offer there, and will it make things up about an image?**

The relevant skill in the Mastodon Posts Skills - Automations.app plugin is `mastodon-media-alt-text`. Alt text is a written description of an image. The plugin's Claude marketplace listing says that the skill writes accurate image descriptions, accessible chart summaries and media notes for Mastodon drafts, which covers both your photos and your charts. On making things up, the listing names invented visual content as one of three things the skill avoids. The other two are sensitive details and accessibility omissions. That description comes from the listing for the plugin, which Automations.app makes.